**StorefrontBackend and MerchantBackend compared**

Each reference agent in anthropics/commerce-agents has an abstract backend class that a deployment implements. The shopping agent uses `StorefrontBackend` and the merchant agent uses `MerchantBackend`.

| | `StorefrontBackend` | `MerchantBackend` |
|---|---|---|
| File | `shopping_agent/backend.py` | `merchant_agent/backend.py` |
| Abstract methods | 11 | 16 |
| Grouping | catalog 2, cart 4, preferences 1, orders 2, policies 1, fulfillment 1 | 8 reads and 8 for the change lifecycle |
| Methods with defaults | `get_account_context`, `get_disclosure`, `checkout_handoff` | `execute_analysis_query`, `get_analysis_schema`, `get_merchant_context` |

The eight merchant reads divide into three for performance, two for catalog, two for inventory and order health, and one for pricing. The eight lifecycle methods are five `stage_*` methods together with `get_pending_changes`, `apply_change` and `discard_change`.

On the storefront side, no method places an order or moves money. The `checkout_handoff` method only names where payment happens, which is a hosted checkout URL or one URL per seller, and the host renders it.

The two backends share a way of describing a product or listing sold by size, color or tier. The product is a family record that carries `options`. Each variant is a separate record that has `option_values` and `variant_of`. Ids are used differently by level: the cart and price or restock writes take the id of a variant, and the gates hold the id of a family. For implementers, `docs/backends.md` gives the mapping from common catalog models and explains what to return when the platform cannot supply a figure.